**No gateway in my setup, Claude Code talks straight to Bedrock Mantle, and I'm getting a 400 that quotes the model ID. What are my options?**

You have two, and both address the same cause: the Amazon Bedrock Mantle endpoint doesn't serve that model, since its lineup is separate from the standard Amazon Bedrock catalog.

1. Replace the ID with a Mantle-format model ID, and make sure it is one that Mantle serves.
2. Run Mantle alongside the Amazon Bedrock Invoke API, so that IDs in other formats are sent to that API. An inference profile ID such as `us.anthropic.claude-sonnet-4-6` doesn't work on Mantle.

These options apply to connections without a gateway. Anyone who connects through a gateway should ask its operator for the model IDs.